Catching a bucket failure early is your job when Enterprise Frontier Safeguards (EFS, beta) keeps Sealed Safety Data in your own cloud account. Speed matters, since restoring the bucket promptly is how you avoid losing data, and your Anthropic account team should hear about the failure right away. Don't wait for a warning email or a change in the bucket's status. What to track is the arrival of new objects in the `slab/` folder.